**How to run and test the Zoom plugin's S2S OAuth with Redis example**

"S2S OAuth with Redis Caching (Production Pattern)" is a Server-to-Server OAuth example in the oauth skill of the partner-built Zoom plugin, found in the anthropics/knowledge-work-plugins repository. It is an Express app that caches a Zoom access token in Redis. These steps configure it and check that it responds.

**Step 1: Write the `.env` file.** It holds five variables: three Zoom credentials, the Redis address and the app's port.

```bash
# .env
ZOOM_ACCOUNT_ID=your_account_id
ZOOM_CLIENT_ID=your_client_id
ZOOM_CLIENT_SECRET=your_client_secret
REDIS_URL=redis://YOUR_REDIS_HOST:6379
PORT=8080
```

**Step 2: Start Redis.** One Docker command runs it and publishes port 6379.

```bash
docker run -d -p 6379:6379 redis
```

**Step 3: Start the app.**

```bash
npm start
```

**Step 4: Call an endpoint.** Set the base URL, whose port matches `PORT=8080`, and request the user list.

```bash
API_BASE_URL="http://YOUR_API_HOST:8080"
curl "$API_BASE_URL/api/users"
```

**What the call exercises.** `GET /api/users` is a protected route, so the app's `tokenCheck` middleware runs first and looks in Redis for a cached token. When there is none, as with a freshly started Redis, `tokenCheck` requests a new token from Zoom and caches it. The cache entry's TTL, or time to live, is the token's `expires_in` value less 10 seconds. Repeating the `curl` command while that entry is still alive finds the cached token, so the middleware does not ask Zoom for another one.